**Quo in the Claude Marketplace: An Overview**

Quo is one of the plugins listed in the Claude marketplace. Its listing describes Quo as a next-generation business phone system that helps teams engage customers, collaborate internally, and scale communication with AI "without losing the personal touch." The plugin carries a short tagline: "Surface call insights and missed opportunities."

Connecting Quo gives Claude access to a team's customer conversations. That access covers three kinds of material: calls, text messages, and contacts.

The Quo listing presents the purpose of this access as inquiry. A user who has connected Quo can put questions to Claude about those customer interactions. According to the listing, the questions can uncover two things: patterns in what customers are saying, and the places where opportunities may be lost. The two halves of the tagline echo this description. "Call insights" corresponds to the patterns in what customers say, and "missed opportunities" corresponds to the places where opportunities may be lost.

In summary, Quo is the phone system through which a team talks with its customers, and the Quo plugin opens those conversations to Claude so that the team can ask about them.